Yusuf keeps the books for a bike repair shop. One parts bill has no purchase order number and prints only payment terms where a due date would be. He wants to know what gets recorded and whether the gaps are filled in.

The ap-processor skill in Anthropic's Small Business plugin pulls these fields from every bill:

- Vendor name as printed, plus the matched vendor record in the ledger
- Invoice number and invoice date
- Due date, or terms if only terms are printed
- Subtotal, tax, freight or delivery, and total
- PO number
- Line items: description, quantity, unit price, extended amount
- Remit-to details (where payment goes), when they differ from the vendor on file

Its rule for gaps is "Empty is a valid value; invented is not." On Yusuf's bill, the terms are recorded as printed and the PO number stays empty.